**Q: I assumed that experimenting with Claude meant following the Quickstart guide and making an API call. Were there other places to try it?**

Yes. As of July 2, 2024, two ways to experiment with Claude were claude.ai and Anthropic's web Console. Those two were the methods listed in a reference answer in the evaluation of the Claude Cookbook's retrieval augmented generation (RAG) guide, published on that date.

An API call was not on that list. During one recorded evaluation run, a generated answer mentioned claude.ai but offered the Quickstart guide and an API call as the second method. The judge model, Claude 3.5 Sonnet, marked that answer incorrect and called the substitution a substantive difference, not a difference in wording.